Warm neutral backgrounds in the Desert Rose theme come from the hex value `#e8d5c4`, the color named Sand. Rich dark contrast comes from `#5d2e46`, which the palette calls Deep Burgundy. Both roles are set out in `skills/theme-factory/themes/desert-rose.md`, the theme's file within the theme-factory skill of Anthropic's GitHub repository anthropics/skills.